**Q: If we cancel our self-serve Claude Enterprise plan today, does the team get cut off immediately? And who's allowed to do it?**

Nobody loses access on the day you cancel. For a self-serve Claude Enterprise plan, cancellation takes effect when the current annual billing cycle ends, and your organization keeps its access until that point.

An Owner or Primary Owner can cancel, and the place to do it is Organization settings > Billing. These steps are specific to self-serve plans. An organization on a sales-assisted Enterprise plan discusses cancellation with its Anthropic Contact or Anthropic's Sales team.